Kenji runs the firewall at an agency field office. A ticket asks him to "open whatever the coding assistant needs," with no ports or destinations listed.

For the Claude Code command-line tool in Claude for Government (early access), two paths must work. Claude Code itself has to reach the gateway address over HTTPS on port 443. That address is the value of `forceLoginGatewayUrl` in the device's managed settings, in the form `https://<claude-for-government-host>/gateway-api`. Separately, the user's browser has to reach the same sign-in hosts that Claude Desktop needs.

Kenji should verify both, since allowing the gateway alone leaves out the browser's part. If the agency reaches Claude for Government on a hostname of its own, its Anthropic representative can say which gateway address to use.